"Can we just switch it on where they already are?" asks a product manager at a construction estimating tool. A large contractor wants to start using a storage bucket that it holds itself, and its Claude traffic runs through a linked workspace, meaning a workspace tied to that contractor's user profile. The workspace is on Legacy zero data retention (Legacy ZDR).

The answer is no. Enterprise Frontier Safeguards (EFS) can't be turned on for a linked workspace that is on Legacy ZDR. The estimating tool's developer instead creates a new linked workspace for the contractor and moves the contractor's traffic to it.

If the contractor uses a key, the developer sends no request through the new workspace, not even a test, until the key is attached. An existing linked workspace that is not on Legacy ZDR follows a different route: EFS is turned on there with the Admin API.